The tres-rollup-rules skill, part of the TRES Finance plugin for Claude Code, proposes rollup rules, which consolidate repetitive sub-transactions into one aggregated entry per day or month. When choosing candidate rules, it tells Claude to reason about five criteria: coverage, an optional discriminating filter, the interval, the rules that already exist, and overlap between rules. Coverage means that each rule should claim a meaningful share of its group. For every candidate, Claude also notes why that combination was chosen.